To show why a contract is on or off a material contracts schedule, every contract reviewed in diligence is recorded in a table with three columns: `Contract`, `Meets prong(s)` and `Include`. A contract satisfying one or more prongs, the conditions in the purchase agreement's Material Contract definition, is marked `Yes`, and one showing `[none]` is marked `No`. This table is Step 2 of material-contract-schedule, a skill in the corporate-legal plugin of Anthropic's claude-for-legal repository.